The only host that a ski resort's snow-report agent ever needs is the resort's own lift-status API. Its developer runs the agent's tools on a virtual machine with wide-open outbound access and has been searching for an Anthropic setting to narrow it.

She should look at her own infrastructure instead. For a self-hosted sandbox on Claude Managed Agents (beta), meaning tools execute in the developer's environment, network access is set by her VPC and firewall rules.

Leaving egress (outbound traffic) unrestricted is a real exposure: if a tool execution is compromised, it can reach arbitrary hosts on the outside. The fix is to write firewall rules that allow outbound traffic only to the endpoints the tools require, which here means the lift-status API and nothing more.